**How to set an accuracy floor for a Claude model**

An accuracy floor is the share of eval cases a Claude model must get right before it ships, and its level comes from one question: what does a single wrong answer cost you? The more expensive a mistake is, the higher the floor should be. At the extreme, say one wrong answer costs $1,000, perhaps because it reached a client. The floor then goes to 100%, and what the model costs hardly matters.